"The limitations are on us building more tools and capabilities, not the agent's ability to orchestrate and make decisions." That statement concerns Freedom Forever's agent system, built on Claude Agent SDK. The same speaker named installation timelines as the solar installer's most important metric and said timelines had never been faster or quality better, with Claude and the agent system contributing. The speaker was Rob Richardson, Freedom Forever's VP of Product.